Late-night players of a true-crime quiz game hit a dead end whenever Claude declines to write a round. The game's backend is in Rust, and its developer wants one request that already includes a backup.

The fit is server-side refusal fallbacks, a beta feature of the Claude API. In the Rust SDK (the `anthropic` crate, in beta), the whole request looks like this, with `client` built by `Client::from_env()`:

```rust
use anthropic::types::beta::messages::{BetaFallbacksParam, BetaMessageParam, MessageCreateParams};

let params = MessageCreateParams::new("claude-opus-5-6", [BetaMessageParam::user("Hello")], 16000)
    .add_beta("server-side-fallback-2026-07-01")
    .fallbacks(BetaFallbacksParam::Default);
let message = client.beta().messages().create(params).await?;
```

All three types come from the beta module, including the unprefixed `MessageCreateParams`. The `16000` is `max_tokens`. If the reply holds a `fallback` block, remove the thinking and tool calls before it ahead of `tool_uses()` or `add_message()`. Platforms without server-side `fallbacks` require a manual retry on the fallback model.